**Q: My tutoring app injects temporary hints like "don't reveal the answer yet." Won't those pile up in the history and cost me tokens forever?**

They won't if you send them as turn-scoped system messages. On Claude Platform, a turn-scoped system message is a type of mid-conversation system message, meaning a system instruction added partway through a conversation without changing the top-level system prompt or the cached prefix before it.

What sets the turn-scoped kind apart is its expiry: it applies only until the next user message. From then on it stays in the history, but it renders nothing and costs no input tokens. Your hint governs the current turn, stops applying when the student replies, and doesn't add to later input costs.